**Q: What argument does `/product-legal:customize` take?**

It takes either a section name or a plain description of the change you want. The skill belongs to the product-legal (Product Counsel) plugin in Anthropic's claude-for-legal repository, where it edits your product counsel profile. Its argument hint reads:

```
argument-hint: "[section name, or describe what you want to change]"
```

You could therefore name a profile area such as Risk calibration, or state the change in your own words. The skill's description also lists phrases that signal when it should be used: "change my [thing]", "update my profile", "edit my framework", "retune my calibration" and "customize".